Halfway through a session, an agent working on a museum's audio-guide app commits a new skill to the repo's `.claude/skills` folder. The developer expects the agent to start using it right away, but nothing changes.

This matches how Claude Managed Agents handles skills in mounted repos. Attaching a repo as a `github_repository` resource also loads any skills kept in the `.claude/skills` directory at the repository's root. Discovery happens once per session, from the repository state checked out when the session starts. Anything added later in that session is not discovered.

To pick up the new skill, make sure it is on the branch or commit that the next session checks out (the `checkout` field, which defaults to the repo's default branch), then start a new session. The folder must be at the root, and this loading applies to cloud sandboxes only.